Browser use (`browser_toolset_20260801`) and computer use (`computer_toolset_20260801`) are the two Anthropic-provided tools for graphical interface work in the Claude API, and the location of the task decides between them. Browser use fits more closely whenever the work stays inside a web browser. Computer use operates a full desktop and is reserved for jobs that no narrower tool can reach: legacy software that has no API, steps that need visual verification, and workflows that span several desktop applications.